**Troubleshooting: error responses when downloading Artifact content (Compliance API)**

These entries cover `GET /v1/compliance/apps/code/artifacts/{artifact_id}/content`, the Compliance API's Download Code Artifact Content endpoint.

**`404`.** Either no such Artifact exists or the API key cannot read it.

**`503`.** The content can't be produced right now. Wait the number of seconds given in `Retry-After`. When that header is missing, retry with backoff.

**`400`, `error.details.error_code` is `cmek_key_disabled`.** The organization's customer-managed encryption key can't be used, for example because it is disabled or revoked. Retry once the key is usable again.

**`422` with `cmek_org_unsupported`.** The organization uses customer-managed encryption keys and the export can't be served for it at the moment. Try again later, and contact Anthropic support if the error continues.

**`422` with `multi_file_unavailable`.** There are two causes. The Artifact is a Claude Doc or Claude Sheet and the request lacks `multi_file_format=zip`, or the latest version cannot be returned as a single file. Add the parameter when the error's message says to.

**`422` with `file_set_unavailable`.** The request set `multi_file_format=zip` for an Artifact that is neither a Doc nor a Sheet, and a file in the latest version has a path the API cannot export. Do not retry.

**`422` with `document_too_large`.** The Doc's or Sheet's export exceeds 16 MiB. Do not retry.

**`422` with `document_unavailable`.** Nothing can be exported. A Doc may have no text tab or be in the trash, and a Sheet may be in the trash. Retrying will not help unless that situation changes.